After connecting repositories to a new vulnerability scanning project, a team may wait several minutes or even hours for the first results, with repository size deciding how long. That wait is the baseline scan in Claude Security, a beta capability for Enterprise plans. You can navigate away and come back later. To hear about results without checking back, turn on email notifications for Claude Security: the email arrives when the scan finishes and the project has new findings.